BrowserStack's plugin for Claude includes four tools with accessibility in their names: `accessibilityExpert`, `fetchAccessibilityIssues`, `createAccessibilityAuthConfig` and `getAccessibilityAuthConfig`. The last two form a create and get pair for an accessibility auth config. The plugin's Claude marketplace listing also names accessibility checks among the things a user can run from plain English prompts.